**Q: I have a job that takes three hours. If Claude Code runs it as a background command in an Agent SDK session, is the two-hour limit the end of the road?**

Not necessarily. Claude Code 2.1.349 (December 16, 2026) improved cloud sessions, `-p` sessions and Agent SDK sessions for this case. When a background command reached its two-hour limit, Claude could now keep waiting for a long job, or resume it. The limit was still described as two hours, and the improvement concerned what Claude could do on reaching it. The same release also covered background commands that are stopped because memory runs low: Claude could now restart one, either to keep waiting for something or to resume a job.